**Q: Our tooling reads YAML. Will a standard parser cope with what `ant` emits for lists and streamed events, or must I stitch pieces together?**

A YAML parser can read it directly. Under `--format yaml`, the Claude API's `ant` CLI gathers the items of a list, or the events of a stream, into one YAML list:

```bash
ant models list --format yaml
```

One combination behaves differently. If you add `--raw-output`, any strings selected by `--transform` (the flag that filters a response with a GJSON path) are printed as plain lines in place of that YAML list:

```bash
ant models list --transform id --format yaml --raw-output
```

Keep `--raw-output` off when a YAML parser is the consumer, and turn it on when you want one bare string per line.